A developer writes a release-notes agent on a self-hosted Claude Managed Agents server and puts the link to the team's style guide in the system prompt. Web access is on and other pages load, yet the agent doesn't open that link.

The `web_fetch` tool accepts URLs only from certain sources. A URL must come from a user message, a custom tool result, a search result, or a fetched page. One that appears only in a system prompt, a file, or an MCP tool result doesn't qualify. The fix is to send the style guide URL in a user message. The same step is needed when a link turns up only in a file or in the output of an MCP tool, while links returned in a custom tool result already qualify.